**Connectors and model training on consumer Claude plans**

Connectors, such as Google Drive and both remote and local MCP servers, receive specific treatment in Anthropic's training policy for Claude Free, Pro and Max, including Claude Code used from those accounts. Their raw content is not part of the chat and coding session data that Anthropic may use to improve its models. An exception applies: connector data may be included if it is directly copied into the conversation with Claude.